A self-hosted Claude Managed Agents server can log in to HashiCorp Vault (`secret_store.type: hashicorp_vault`) by presenting its Kubernetes service account token. Each login uses the token at `/var/run/secrets/kubernetes.io/serviceaccount/token` unless `secret_store.kubernetes.service_account_token_file` names another path. Vault's mount for the method is taken to be `kubernetes` unless `secret_store.kubernetes.mount_path` differs. You must supply a Vault role bound to that service account, in `secret_store.kubernetes.role` (`CMA_SECRET_STORE__KUBERNETES__ROLE`).

```yaml
secret_store:
  type: hashicorp_vault
  prefix: cma/
  address: https://vault.example.com
  kubernetes:
    role: cma-server
```